A maintainer of an open-source charting library learns that tooltips stopped rendering sometime this month. Many contributors have merged work lately, and he wants to know whether one particular change lines up with the breakage.

With a source control tool connected, the `/debug` skill can look into this. The skill is part of the Engineering plugin in Anthropic's knowledge-work-plugins GitHub repository, and it marks this kind of tool with the placeholder `~~source control`. If that connection is present, the skill tells Claude to do two things.

One is to identify recent commits and PRs (pull requests) that touched the affected code paths. The other is to check whether the issue correlates with a specific change.

He invokes `/debug` followed by a description of the tooltip problem. Both actions depend on the connection; without it, he can still tell Claude what changed recently, one of the inputs the skill asks for.